**`await interrupt()` gives me `undefined` on one machine and an object on another. What's going on?**

The two machines are most likely running different Claude Code versions. In the TypeScript Agent SDK, `interrupt()` resolves with an interrupt receipt when the CLI advertises the `interrupt_receipt_v1` capability in `SDKSystemMessage.capabilities`, which requires Claude Code v2.1.205 or later. The receipt's type is:

```typescript
type SDKControlInterruptResponse = {
  still_queued: string[];
  cancelled?: string[];
};
```

CLIs older than v2.1.205 respond to an interrupt with an empty success payload, and `interrupt()` then resolves to `undefined`. Code that has to work with both should check for a receipt before reading `still_queued`.